A hobbyist building a home-brewing companion logs every batch in one endless conversation with Claude Sonnet 5. She wants the history condensed on bottling day, finds that Claude Platform can do it, and wonders why an extra dated string has to accompany the call.

The string is a beta header. Beta headers give access to experimental features and new model capabilities before they become part of the standard API. On-demand compaction, where the application requests a summary and then continues from it, is in beta on the Messages API, so it needs `compact-2026-09-04`.

On bottling day her app sends the conversation with that header and `"compaction": {"type": "summarize"}`. Claude Sonnet 5 returns a `compaction` block containing a readable summary and a signature. She sends the block back exactly as received, first in `messages`, and includes the same header on each request that contains it.